**`GET /v1/compliance/apps/code/artifacts/{artifact_id}/content`**

This Claude Compliance API route, titled Download Code Artifact Content, streams an Artifact's current content as the response body. The data arrives in chunks, with no `Content-Length`.

```
GET /v1/compliance/apps/code/artifacts/{artifact_id}/content
```

Its only path parameter is `artifact_id`. A sibling route ending in `/versions/{version_id}` streams the content of one specific version instead.